**Worked example: annotating a model entry for Claude Mythos 5**

An engineer at a verified organization keeps an internal record for each Claude model that her team calls. Access to Claude Mythos 5 requires verification through one of Anthropic's programs, such as the Cyber Verification Program, and her team already has it. She fills in three fields and attaches a link to each.

**Identifier.** The team calls the Claude API directly, so she writes `claude-mythos-5`. A colleague asks how that string relates to aliases and pinned snapshots. She links the Claude Platform page that explains all three concepts, "Model IDs and versioning": https://platform.claude.com/docs/en/about-claude/models/model-ids-and-versions.

**Budget.** A planned job sends 2 million input tokens and receives 200,000 output tokens, with no caching. At $10 and $50 per million tokens, that comes to $20 plus $10, or $30. The Batch API takes 50% off both input and output, which brings the job to $15. For the rates behind such estimates she cites https://platform.claude.com/docs/en/about-claude/pricing, the Pricing page, where batch discounts and prompt caching rates are part of the complete price list.

**Safety background.** Her team lead wants to read how the model was assessed. She points to the system card and adds a note that the document is shared: its safety evaluations and deployment decisions apply to Claude Mythos 5 and Claude Fable 5 alike. The address she records is https://www.anthropic.com/claude-fable-5-mythos-5-system-card.